**Q: REST API or MCP for a Zoom project? How does the Zoom plugin for Claude choose?**

The choice follows the kind of work. The `zoom-general` skill in the partner-built Zoom plugin (Anthropic's knowledge-work-plugins repository) lists four routes:

- Deterministic automation, configuration or reporting with explicit request control: `zoom-rest-api`.
- AI-driven tool workflows (AI Companion/agents) over Zoom data: `zoom-mcp`.
- AI-driven Whiteboard workflows over Zoom Whiteboard MCP: `zoom-mcp/whiteboard`.
- Enterprise AI systems with a stable API core plus an AI tool layer: `zoom-rest-api` combined with `zoom-mcp`.

The skill's stated reasoning is that the REST path gives explicit request/response control and repeatable behavior, while MCP is optimized for dynamic tool discovery and agentic workflows. In the combined design, APIs run core system actions and MCP exposes curated AI tools and context.